A mining-equipment dealer buys Claude through Google Cloud and has no direct Claude API account. Its developer wants quote documents built with packaged instructions and scripts, and wonders whether a second account must be opened first.

Agent Skills, the feature for such organized folders, accept either Claude API credentials or credentials for a cloud platform that offers Skills. Their status is stable on the Claude API, Claude Platform on AWS, Claude Models on Google Cloud (Anthropic managed), and Microsoft Foundry. If the dealer's access is through Claude Models on Google Cloud (Anthropic managed), its existing credentials are suitable. Microsoft Foundry carries two limits: Skills are offered on Hosted on Anthropic deployments only, and the skill version download endpoint, `GET /v1/skills/{skill_id}/versions/{version}/content`, is not supported there. On every platform the request also needs the code execution tool in `tools`.